`kms:GenerateDataKey` and `kms:Decrypt` let a role encrypt and decrypt with a key in the Amazon S3 setup for Enterprise Frontier Safeguards (EFS, beta) customer-owned storage. Like every KMS permission these roles have, they apply only to the KMS key that the setup file creates for your bucket. Both also carry the `kms:ViaService` condition for Amazon S3 in your bucket's region. As a result, a role can use the key to encrypt or decrypt through Amazon S3 but not by calling AWS KMS itself.